Team and Enterprise plans start from different defaults for making desktop apps out of Claude artifacts. An Enterprise organization has the capability switched off until an owner enables it, while Team has it enabled by default but with full access turned off. Hybrid deployments and HIPAA-ready organizations are unable to use it. Anthropic set out these terms on November 24, 2026, when the beta of "Install as app" was rolling out on all plans.